**Worked example: a pull request reviewed by the Claude Code security review GitHub action**

The security review GitHub action for Claude Code examines pull requests (PRs) for vulnerabilities. Once configured, it triggers automatically on new pull requests, reviews the code changes, and posts inline comments on the PR describing any concerns it found, along with recommendations for fixes. A case that Anthropic reported from its own codebase shows what such a review can catch.

**The change.** During the week before Anthropic's August 6, 2025 announcement, a team at the company built a new feature for an internal tool. It depended on starting a local HTTP server intended to accept local connections.

**The finding.** The GitHub action identified a remote code execution vulnerability in that feature, exploitable through DNS rebinding.

**The outcome.** Anthropic reported that the vulnerability was fixed before the PR was merged.

This case was one example of a broader practice. Anthropic said in the same announcement that it uses the Claude Code security review features to help secure the code its team ships to production, Claude Code included. It also said the action had already caught security vulnerabilities in the company's own code and kept them from being shipped.

Anthropic describes the team-level effect of the action as a consistent security review process across the entire team, one that ensures no code reaches production without a baseline security review.